# Help desk questions about SSH sessions in Claude Desktop

These answers are for administrators whose users sign in to Claude Desktop with a Claude account and use SSH sessions, which run Claude Code on a remote machine.

**Our Macs have no mobile device management (MDM) policy for Claude Code. Where do the SSH keys go?**
Put `sshConfigs`, `sshHostAllowlist` and `disableDesktopLocalSessions` in the managed settings file, which on macOS is `/Library/Application Support/ClaudeCode/managed-settings.json`.

**Two people use the same deployed connection but log in under different names. Why?**
Each saved connection in `sshConfigs` has an `sshHost` value. Desktop picks the username in this order:

1. The `user@` prefix on `sshHost`, if the value has one.
2. The `User` value for that host in the person's `~/.ssh/config`.
3. The person's local username.

Without a prefix, the name depends on each person's own setup.

**A session failed with this message. What should we allow?**

```text
SSH host "bastion.example.com" is not allowed by your organization's managed settings. It is a jump host on the way to "devbox".
```

On Claude Desktop v3.1623.0 or later, the name after `SSH host` is the missing jump host, here `bastion.example.com`. Add it to `sshHostAllowlist`, the list of approved hostname patterns, in every managed source that sets a list, and then ask users to quit and reopen Desktop. Users can also start sessions on any host you list. When several jump hosts are missing, each error reports only one of them.